**Knowing the agent has read a run's ending notice**

How can a client be sure the agent knows that its dynamic workflow run ended? In Claude Managed Agents (beta) the server tells the agent through an ending notice, and most idles are no evidence that the agent read it. An idle waiting on the client (`requires_action`), one at the budget (`budget_reached`) and one after the agent gave up on an error (`retries_exhausted`) are all silent on the point. One kind is held back until the notice has been read: `session.status_idle` whose `stop_reason` is `end_turn`.